# Reference: features that differ in the unified Claude experience

The unified Claude experience merges chat and Claude Cowork into one conversation on Pro, Max, and Ultra plans, and on Team and Enterprise plans where **Chat and Cowork unified** is turned on. Cowork's features are available from any conversation, apart from a short set of limits. Five features either behave differently or are absent.

| Feature | Status in unified Claude |
|---|---|
| **Add from GitHub** | Not supported |
| **Branching** from an earlier point in a conversation | Not available |
| **Incognito chats** | Work, without file creation or code execution |
| **Search** | Covers chats and new conversations, excludes older Cowork tasks |
| **Dispatch** | Retired |

The five fall into two groups.

**Features you can't use.** A person who looks for **Add from GitHub** in a unified conversation is looking for something the experience doesn't support. Branching is likewise unavailable. Dispatch, a Claude Cowork feature, is missing because it has been retired, and the support article at support.claude.com/en/articles/13947068 explains what happened to it.

**Features that work with a restriction.** You can still open an incognito chat, but Claude won't be able to produce a file or execute code while you're in it. That rules out the finished, editable files that multi-step tasks normally return. Search also keeps working within a narrower scope, since Cowork tasks from before aren't among its results.

To confirm that this table applies to you, look at the message box after opening Claude. An account that still shows both **Chat** and **Cowork** options hasn't had the unified experience enabled, and it keeps using the two separately.